The `anthropic-workspace-id` header goes on inference and resource requests to Claude Platform on AWS, and adding it is one of three changes when you migrate from the first-party Claude API. The other two are the base URL and the authentication method. Request and response shapes stay as they are, because the platform serves the Claude API at `/v1/{endpoint}`. Some platform features differ, so identical shapes don't mean identical feature support.